**My input line turned into a question**

*I was following a Claude Managed Agents session with `ant beta:sessions connect` and the prompt now reads "Allow tool call?" What triggered it, and what happens when I answer?*

A tool call is waiting for your approval. That occurs in two cases: under an `always_ask` policy, or under an `auto` policy when the server reaches no determination. You have three choices: **Yes**, **No**, or **No, and tell the agent why**.

Whichever you select, the `ant` CLI sends it to the session as a `user.tool_confirmation` event. If you type a reason, such as "use the staging folder instead", that text travels in the event's `deny_message`.